**`sandbox.idleTimeout` in the Kubernetes key swap**

`sandbox.idleTimeout` sets the pause when you replace the sample server API key of self-hosted Claude Managed Agents on Kubernetes. After stopping clients and your own workers, wait 1 minute longer than its value so that sandboxes save memory store files: 6 minutes by default, 31 on 0.15.0 or earlier. Edit only `CMA_SERVER__API_KEY` in the `cma-server-keys` Secret (`cma-onprem-server` under the earlier names), since your encryption key lives there too. Save the logs, scale the server's Deployment to zero, and scale up once its pods are gone.